# Where to look when Claude for M365 can't reach a model: a guide by connection path

The Claude add-ins for Excel, PowerPoint, Word, and Outlook can connect through an LLM gateway or directly to Amazon Bedrock, Google Cloud Vertex AI, or Microsoft Foundry. The wording on screen and the connection path together point to the right check.

**First, read the message.** An error that begins "No Claude model" or "Model unavailable" is what the three direct paths usually show when the add-in finds no Claude models at connection time. Gateway users with the same problem usually land on an "Enter model name" screen during sign-in.

**Then match the path.**

- *Bedrock direct or Vertex AI direct:* at least one Claude model must be enabled in the account and region, and it must be Claude Sonnet 4.5 or later.
- *Foundry direct:* the resource Model catalog must hold at least one deployed Claude model under its default deployment name, for example `claude-opus-4-8`.
- *Gateway set to `gateway_api_format: bedrock` or `vertex`:* the failure means that no built-in model answered the add-in's test requests. The question for the IT team is whether the gateway's traffic goes to a region or project that has Claude models enabled.

**A different message needs a different check.** "This model requires a data retention setting" is a refusal of one selected model. The provider turned it down because of how the account's data retention is set. Look for "data retention mode" on Amazon Bedrock and "data sharing" on Vertex AI, which are the providers' names for the setting. Two ways forward exist: pick another model from the add-in's model menu, or change the setting with the provider.